Imagine a deploy that renames a parameter on a `get_weather` tool while cached Claude API conversations are in progress. The next request can't reuse the tools, system or messages cache, since tools sit at the front of the prefix and everything behind them is invalidated too. If the model has preserved thinking, resending the thinking blocks that follow the edit may also return a 400 error, which is avoided by making the tool change through an appended message. Both effects come from modifying tool definitions.